A birdwatching app has tools for recent sightings, sunrise times and trail closures. Its developer wants all three fetched together when someone asks where to go at dawn, and has spent an afternoon hunting for the setting that switches this on.

There is nothing to switch on. The feature is parallel tool use, and the Claude API has it on by default. Claude 4 and later models make parallel calls when a request benefits from multiple tools, so one response with a `stop_reason` of `tool_use` can hold several `tool_use` blocks. The app runs them and returns one `tool_result` for each, all in the next user message.

The explicit setting works in the other direction. To turn parallel calls off, put `disable_parallel_tool_use: true` inside the `tool_choice` object, for example `{"type": "auto", "disable_parallel_tool_use": true}`.